The `hooks` object in a Claude Code settings file uses event names as its keys. Each event name holds an array of entries, and each entry has a `matcher` and its own `hooks` array of objects with a `type` and a `command`. This example attaches a macOS desktop notification, sent with `osascript`, to the `Notification` event:

```json
{
  "hooks": {
    "Notification": [
      {
        "matcher": "",
        "hooks": [
          {
            "type": "command",
            "command": "osascript -e 'display notification \"Claude Code needs your attention\" with title \"Claude Code\"'"
          }
        ]
      }
    ]
  }
}
```